**Q: The sample accounts and customers in the Claude Agent SDK workshop look pretty realistic. Are those actual companies with the details lightly changed?**

They aren't. All companies, people and services in the mock data of anthropics/agent-sdk-workshop, the hands-on workshop repo for the Python Claude Agent SDK, are fictional. That covers the data behind scenarios such as case T-1050 in the customer-support breakout, account A-2201 in account-intelligence, and the checkout incident in sre-agent.

The mock data is static JSON stored in the repo, and it backs every tool. It serves as scaffolding for teaching the pattern. If you add a breakout (one of the agent-assembly exercises under `02-breakouts/`), keep your own companies, people and services fictional too, since this is one of the repo's hygiene rules.